Code that treats Claude's reply as one string misreads what the Anthropic Python SDK returns. A call to `client.messages.create` yields block objects in a list, and a given block may be a `ThinkingBlock` or a `ToolUseBlock` just as it may be a `TextBlock`. The safe habit is to look at `.type` on every block before touching `.text`:

```python
texts = [block.text for block in response.content if block.type == "text"]
```

The list being filtered in that line is `response.content`, the field that holds the content blocks of a Claude API response.